**Q: Writing a Bedrock example for Claude Cookbooks. Same IDs as the Claude API, so `claude-opus-5-5` works as is?**

No. According to the CLAUDE.md file in anthropics/claude-cookbooks, Bedrock model IDs follow a different format:

- Opus 5.5: `anthropic.claude-opus-5-5`
- Sonnet 5.5: `anthropic.claude-sonnet-5-5`
- Fable 5.1: `anthropic.claude-fable-5-1`
- Haiku 5.5: `anthropic.claude-haiku-5-5`

For global endpoints, which the file recommends, prepend `global.`, as in `global.anthropic.claude-opus-5-5`.

These IDs are for Bedrock's Messages-API endpoint. Integrations that only go through InvokeModel, for example `boto3` `invoke_model` or fine-tuning jobs, use the dated form instead, such as `anthropic.claude-haiku-4-5-20251001-v1:0`. So check which route your integration takes before picking the ID.